Claude in Chrome is available to use in Claude Enterprise, but sending data to third parties through it isn't covered under Anthropic's Business Associate Agreement (BAA). It is off by default in organizations that have enabled HIPAA, and an Owner can turn it on in Organization settings > Claude in Chrome. Administrators who enable Claude in Chrome are responsible for ensuring that their workforce uses it in compliance with applicable legal obligations.